Only staff at an architecture-rendering company can currently link their Claude accounts to its product, because the OAuth app is limited to its own organization. Management now wants outside customers to be offered quick registration when they add the connector in Claude.

Anthropic reviews a connector before it turns on the **Continue with Claude** dialog box, the visible part of sign-up from your connector in the Signing in with Claude beta. Usually a developer requests that review when the app is **Active**, is open to any Claude user, and has no other review open; an earlier connector request counts as an open review. This company must first open its app to other people. An app whose status is **Testing** must first be published for review. The team can continue once the status is **Active** and **Who can link** reads **Any Claude user**.